**Authentication for `GET /v1/organizations/analytics/cost`**

`GET /v1/organizations/analytics/cost`, the Claude API's beta Get Cost By Dimension endpoint, accepts two kinds of credential. One is an API key that carries the `read:analytics` scope. The other is an Admin API key. A request needs one of the two in order to retrieve the organization's USD cost broken out by dimension.